**Redlining at the Smallest Granularity: The vendor-agreement-review Skill**

A redline is a marked-up contract showing the changes one party proposes to the other's draft. The vendor-agreement-review skill, part of the commercial-legal plugin in Anthropic's claude-for-legal GitHub repository, tells Claude to edit at the smallest possible granularity because "a redline is a negotiation artifact, not a rewrite."

The skill argues from the reader's side of the table. Replacing a clause wholesale signals "we threw out your drafting." It is aggressive, it makes the counterparty re-read the entire clause, and it discards the portions of their language that were acceptable. Surgical redlines, such as striking a word, inserting a phrase or restructuring a subclause, signal "we have specific asks" and take less time to read, understand and accept.

The default is the smallest edit that reaches the playbook position, meaning the team's recorded stance on that term. The preferences run in order:

1. A word before a phrase: "twelve (12)" → "twenty-four (24)".
2. A phrase before a sentence: "paid by the Buyer" → "paid and payable by the Buyer".
3. A restructured subclause before a replaced sentence, for instance adding "(a)" and "(b)" to split a compound condition.
4. A sentence before the clause.

Whole-clause replacement is permitted under one condition: the counterparty's version is so far from the team's position that surgical edits would be harder to read than a fresh draft. The transmittal, the note that accompanies the markup, must then say that the clause was replaced because the changes were extensive and offer to walk through the delta.

For close calls the rule is "When in doubt, smaller." The skill reasons that a client who gets a surgical redline trusts the drafter read carefully, while a client who gets a wholesale replacement wonders whether the drafter read at all.